**CLAUDE.md scope across directories**

CLAUDE.md is a guidance file that Code Review for Claude Code picks up at every level of a repository's directory hierarchy. The location of the file sets its reach: rules written in a subdirectory's CLAUDE.md apply only to files under that path. Code Review is the Team and Enterprise plan feature that analyzes GitHub pull requests and comments inline on the lines where it finds issues.